An auction house's developer inherited half-finished scripts for connecting Claude to private lot-catalog tools. The scripts expect two variables, and nobody noted where their values come from or what consumes them.

Both belong to an MCP tunnel, the Claude Platform research preview feature for reaching a private MCP server. In the Claude Console she opens the tunnel and finds them in its **Connection** section. **Domain** looks like `abcd1234.tunnel.anthropic.com`. For **Token**, she clicks the eye icon and then copies.

```bash
export TUNNEL_DOMAIN=YOUR_TUNNEL_DOMAIN_HERE
export TUNNEL_TOKEN='eyJ...'
```

In the quickstart setup they go to different places. `TUNNEL_DOMAIN` is written into the proxy's server certificate (as its CN and subject alternative names) and into the `tunnel_domain` setting of the proxy config. `TUNNEL_TOKEN` is handed to the `cloudflared` container as an environment variable.